At a moving company, the timesheets this period show one regular driver with no hours at all, a packer with a 17-hour Saturday, and a third worker on the job every day for a week. The owner wonders which of these will get raised before pay goes out.

All three match hours checks in the payroll-prep skill of Anthropic's Small Business plugin. Zero hours for someone who normally works is flagged because it is often a missing timesheet and sometimes a quiet termination. More than 16 hours in a day is flagged because it is almost always a punch error on the time clock, though occasionally real. Seven consecutive days worked is flagged because it matters for fatigue and, in some states, for premium pay.

Claude raises each one as a question to the owner and leaves the recorded hours unchanged.